**`client.converse` on Amazon Bedrock**

`client.converse` is the Python call that sends a list of messages to Claude on Amazon Bedrock. It is given `modelId`, which identifies the model, and `messages`, the conversation list. In the code below, `client` is your Bedrock client and `model_id` holds the model's ID. The call can be placed inside a `chat(messages)` helper that hands back the reply text.

```python
def chat(messages):
    response = client.converse(
        modelId=model_id,
        messages=messages
    )
    return response["output"]["message"]["content"][0]["text"]
```